A nonprofit wants its letters, proposals and reports to sound alike no matter who drafts them. That depends on recording the tone it uses, its terms for the people it serves and its way of asking for support. Claude can produce such a document, checking first whether one already exists and otherwise working from past materials plus questions to the user. Any guideline that is Claude's suggestion is labeled that way. The skill that does this in Claude Cowork is /org-voice-guide, part of the Claude for Nonprofits plugin.